Claude Models on Google Cloud (Anthropic managed) is the Claude API run by Anthropic and reached through a Google Cloud project. Anthropic acts as the data processor for this offering. Not all processing stays inside Google Cloud: some supporting services, Anthropic's trust and safety systems among them, process data outside it. For data retention, the offering applies the same policy as the Claude API, and that includes the policy's model-specific requirements.